**New to the help desk here. Users report two different messages in Claude Desktop: "This account is not approved by your enterprise admin" and "Restricted by your admin." Are they the same problem?**

They're related but point at different things, and both can show in standard Claude Desktop when other accounts are blocked. "This account is not approved by your enterprise admin" is about the account: it doesn't belong to any allowed organization, and logging out is the person's only option. "Restricted by your admin" is about one organization shown in the menu, and it tells the person that this organization isn't allowed. Ask users which wording they see to learn whether the account or a single organization is being refused.